**Keeping defaults for computer toolset members**

Three spellings give every member of the computer toolset its defaults in Claude's beta Messages API: no override field, a null value, or an empty object. They mean the same thing because a member whose key is missing keeps its defaults. To change one member, a developer adds an override under that member's name. The field on `computer_toolset_20260801` that holds these sparse overrides is `configs`.

```json
{ "type": "computer_toolset_20260801" }
```

```json
{ "type": "computer_toolset_20260801", "configs": null }
```

```json
{ "type": "computer_toolset_20260801", "configs": {} }
```